**`name` body parameter of Update RBAC Group**

`name` is the only body parameter that the Claude API's Update RBAC Group endpoint (`POST /v1/organizations/rbac_groups/{rbac_group_id}`) takes. It carries the name of the RBAC Group. Its type is an optional string or null, with a minimum length of 1 and a maximum length of 255.

```json
{
  "name": "Engineering"
}
```

The endpoint is limited to Claude Enterprise organizations, and it cannot modify groups provisioned by an identity provider (source type `"scim"`).